Owners on Claude Team or Enterprise plans sometimes want to look at each skill and plugin before the whole organization can get it. That check does not happen when Publishing, the setting that governs users publishing to the organization library, is "Open": in that mode a user's published item lands in the library unreviewed, and everyone in the organization has access to it. To put an owner's approval between a user's publish action and the rest of the organization, set Publishing to "Requires review."